Kubernetes projected service-account tokens are rotated well ahead of their `exp` (expiry) claim, and a workload using Workload Identity Federation for the Claude API follows that rotation automatically. Each time the Anthropic SDK trades an identity JWT for an Anthropic access token, it reads the token file again and presents whatever the file currently holds. The file it rereads is the one named by `ANTHROPIC_IDENTITY_TOKEN_FILE`.